An empty panel keeps flashing in a podcast studio's show-notes tool. The tool runs on Claude Managed Agents, and its developer built a sidebar meant to print the agent's reasoning while it outlines an episode. The sidebar opens each time the session emits `agent.thinking`, yet there are never any words to display.

The handler isn't dropping anything. In a Managed Agents session, `agent.thinking` is a progress signal, and it holds no thinking text. The right use is a status indicator: when the event arrives, show a label such as "Working on your outline" in place of the sidebar.

No agent setting adds the text, since Managed Agents sets the thinking configuration and an agent has no `thinking` field. The `display` option, with values such as `"summarized"` and `"omitted"`, is part of the `thinking` field on Messages API requests (`messages/create`).